**Q: What do I gain by connecting the MCP servers in the Zoom Plugin for Claude?**

Connecting them adds three things to the partner-built Zoom Plugin from Anthropic's `knowledge-work-plugins` repository. The first is live MCP tool discovery and execution against Zoom-hosted MCP servers. The second is real meeting-search, recording-resource, and document workflows. The third is Whiteboard-specific tool access, when applicable. The plugin calls this supercharged mode, in contrast to standalone mode, where Claude relies on the bundled Zoom skills and reference material. The servers involved are `zoom-mcp`, `zoom-docs-mcp`, and `zoom-whiteboard-mcp`, all defined in `.mcp.json`.